**Recovering when Claude's reply isn't what the code expected**

An unexpected or missing answer from the Claude Messages API calls for different fixes depending on how the response ended. Hitting the token limit can leave no `text` block at all; the response then shows `max_tokens`, and the remedy is a higher limit on a resent request. A decision by Claude to decline shows as `refusal`, and trying another model is an option. In all remaining cases, either resend or report the failure. The field that carries these values is `stop_reason`.